Two Slack replies point to the same Claude Tag blocker: "Claude isn't available for organizations with restricted compliance settings." and "Claude in Slack is not available for your organization". An admin can't clear either one by changing a setting and should reach out to the account team. The cause lies in the paired Claude organization, which has a restricted compliance configuration such as Zero Data Retention (ZDR).